The Noteplan MCP server, which the Claude marketplace lists as a plugin for interacting with the NotePlan app on macOS, is described as working locally. The listing's exact statement is "All operations run locally on your device." The word "all" covers the operations that the listing describes, such as editing notes and tasks, searching notes, and managing calendar events and reminders.